# Briefing: Rounding in the Pitch-Deck Skill

**Subject.** This briefing covers the rounding guidance in calculation-standards.md, a reference file of the Pitch Agent plugin's pitch-deck skill in Anthropic's anthropics/financial-services repository.

**Status of the guidance.** The file calls these "typical conventions" and says to adjust them to the magnitude of the values and the style of the template.

| Value type | Typical rounding | Example |
|---|---|---|
| Market sizes of $10bn+ | Nearest $1bn | 18.47 → $18bn |
| Market sizes under $10bn | Nearest $0.5bn or $0.1bn | 2.3 → $2.5bn |
| Size ranges | Match precision of sources | 14.9-22.1 → $15-22bn |
| CAGR (compound annual growth rate) | Whole % or 0.5% | 16.4% → 16% or 16.5% |
| Market share | Nearest 5% or match source | 27.7% → 25% or 30% |
| Revenue ($m) | 1 decimal | 18.47 → $18.5m |
| Multiples | 1 decimal | 9.688 → 9.7x |

**Principles behind the table.** A rounded number should not differ materially from the original, which means small values call for finer precision. Treating similar figures the same way is more important than being precise. A range is rounded down at its low end and up at its high end. Summary statistics, such as the mean and the median, keep the precision of the data they summarize.

**Case: market share.** The file computes share as follows:

```
Market Share = (Segment Size ÷ Total Market Size) × 100
```

Dividing an $18bn online segment by a $65bn total market gives 0.277, or 27.7%. In the file's verification example this confirms a stated share of 28%. In its rounding table the same 27.7% is shown as 25% or 30%.